While paging through a very large local session, a Compliance API client might get a 429 of type `rate_limit_error` without having exceeded the shared limit or any other request budget. The server is reading too many large transcripts at once, and the organization itself is under no limit. This can happen with either `order` value, and only on `GET /v1/compliance/apps/sessions/local/{session_id}/messages`. Real rate-limit responses have the same status and type, and the message wording could change, so the dependable marker is the value `transcript_read_server_busy` in `error.details.error_code`.